**Granting motion pieces or design system editing on Claude Enterprise**

A team on the Claude Enterprise plan that wants to produce short motion pieces, which play in place and can be exported as video, needs a custom role with the Motion capability if its members are on custom roles. People who should create design systems or edit existing ones need a different capability, named Design systems. A member has either ability when any one of their custom roles grants it, provided the feature isn't disabled at the organization level.